Fast mode leaves the model alone and alters how it is served. When a Claude Messages API request names `claude-opus-5-5` and sets `speed: "fast"`, Claude Opus 5.5 answers it, running under a faster inference configuration. Its intelligence and capabilities match what the same model offers at standard speed. The differences a developer sees are a higher output rate, up to 2.5x more output tokens per second, and premium pricing. The same holds for the other supported models, including Claude Fable 5.2 and Claude Mythos 5.2.